**Reading a citation for a plain-text document**

To display a quote from a plain-text document that Claude cited, an app needs the words, the document and the position. The Claude API puts the words in `cited_text`. It identifies the document by number in `document_index` and by name in `document_title`, for example `0` and `"Returns policy"`. The position is given by the pair `start_char_index` and `end_char_index`, such as `47` and `95`. A citation with this set of fields is labeled `"type": "char_location"`.